Withdrawal of approval is an action Anthropic can take against a customer who gets Enterprise Frontier Safeguards (EFS) through a platform, meaning an organization that offers EFS to its own customers. Once the approval is withdrawn, Anthropic can refuse that customer's requests in a workspace that has EFS turned on. Onboarding therefore doesn't end the platform's attention to approval. Regular checks on each onboarded customer reveal a withdrawal earlier than a run of failed requests would.